Three webhook fields can be placed under a customer's key on Claude Platform, and only on the condition that the organization's Default Workspace uses one. They are an endpoint's signing secret, description, and name. Event types, endpoint URLs, and every other field remain with Anthropic's key whether or not that condition is met. This split is how CMEK (customer-managed encryption keys) treats organization webhooks, a beta feature.